Every turn of an async tools conversation goes out through the same call in Anthropic's Python loop for the Claude Messages API:

```python
response = client.messages.create(model="claude-opus-5-6", max_tokens=16000, tools=tools, messages=messages)
```

A slow tool needs nothing special in its definition, only `name`, `description` and `input_schema`. Next to it, `tools` carries the wait tool declaration, `{"type": "wait_20261101", "name": "wait", "max_wait_seconds": 600}`. For type hints, the loop imports four names from `anthropic.types`: `MessageParam` for history entries, `ContentBlock` for response content, `ToolResultBlockParam` for results, and `ToolUnionParam`, so that `tools` is annotated `list[ToolUnionParam]`.